"Secure, production-ready AI orchestration for privacy" is the one-line description attached to a privacy operations plugin in the Claude marketplace. That plugin is DataGrail. People who want to automate privacy work such as data subject reporting from within Claude can find its listing at claude.com/marketplace/plugins/datagrail, where an "Add to Claude" link adds it to Claude.